The MCP Agents Interest Group evaluates which of the remaining gaps for agent-backed systems require support in the Model Context Protocol (MCP) itself. Its evidence is production use cases and prototypes. On that basis the group will recommend how to evolve the protocol, create additional extensions, or document how existing MCP primitives should be used consistently.